**Repo dropped from Claude Code Review. Does the log keep its name?**

It does. In the Compliance API activity feed (`GET /v1/compliance/activities`), taking a repository out of the org-level Claude Code Review configuration is recorded as a `claude_code_review_repository_removed` activity. Its `repo_name` and `repo_owner` fields hold the repository's name and owner as they were at deletion time, so read them as a snapshot of that moment. The `config_id` field is the ID of the repository configuration that was deleted. All three are strings. The counterpart for additions, `claude_code_review_repository_added`, also carries a `config_id`, a `repo_name` and a `repo_owner`.